**What a system message doesn't enforce**

A `role: "system"` message in a Claude API conversation, on a model that accepts system messages, is treated by Claude as an instruction from the operator. It doesn't guarantee that Claude follows the instruction. For that reason, limits such as read-only mode should be applied in the code that runs the tools, where the application decides whether a requested tool call is carried out.